**Q: If I write `{"type": "agent", "id": ...}` with no version in a Claude Managed Agents roster, which version of the worker do I get?**

The latest one as of the moment the coordinator is saved. In `subagents.predefined_agents` of a `multiagent_20261001` block (beta), an agent reference without `version` pins whatever was newest at the coordinator's save time. To choose the version yourself, state it. In Python, with `test_writer` as an agent you created earlier:

```python
{"type": "agent", "id": test_writer.id, "version": 4}
```

That entry fixes the roster member at version 4. The other way to name a stored agent is a bare ID string such as `"agent_abc123"`, which references the latest version of that agent and has no place for a version number.